Some contract terms are what an organization prefers, some can be accepted without escalation, and some require review by senior counsel or the involvement of outside counsel. A contract review playbook should record these as standard positions (one set per major clause type), acceptable ranges and escalation triggers. Kept in local settings such as `legal.local.md`, that playbook is what the review-contract skill in Anthropic's Legal Productivity Plugin looks for before it analyzes the clauses.